Suppose an automation script manages workspaces successfully with an `sk-ant-admin...` key, then tries to delete a telemetry destination. That request needs a different credential, as does creating or changing a destination. API keys are also turned away by the service account, federation issuer and federation rule endpoints. All of these parts of Anthropic's Admin API are OAuth-only, and the credential they require is an `org:admin` OAuth token.